**My MCP spec proposal got closed by a Working Group Lead. Can they even do that? Any recourse?**

They can, and you do have recourse. SEP-2149, the Final Model Context Protocol process proposal on group governance created 2025-01-15, makes Working Group Leads responsible for triaging SEPs (Specification Enhancement Proposals) in their group's scope area. Triage includes closing SEPs that do not fit the roadmap, provided the Lead documents the rationale. As the author, you may appeal the closure to the Core Maintainers. Working Group Leads are also responsible for driving proposals through the SEP process to resolution. These SEP duties are assigned to Working Group Leads specifically and are not among the responsibilities shared by all group Leads.